**`StreamableHTTPServerTransport` and session rehydration**

`StreamableHTTPServerTransport`, part of the reference Model Context Protocol (MCP) TypeScript SDK, stored session state in private instance fields and had no API to rehydrate that state from external storage, according to issue modelcontextprotocol/typescript-sdk#1658 from March 2026. SEP-2567, created 2026-03-11, cited the issue when noting that the SDK offered no public API for reconstructing a session on a different node. Multi-node deployments therefore could not honor session resumption, even when a client attempted it.